**Someone pasted a diagram into a local session, and the Compliance API gives me a `text` block at that position. Is my decoder mangling the image?**

Your decoder is fine, because the image was never in the response. Anthropic's Compliance API omits images and other binary content from session transcripts, which hold only user prompts, assistant responses, and tool activity. In a local session transcript, meaning one from a session on the user's machine, a placeholder `text` block sits where the binary content was dropped. The placeholder tells you where something was omitted. Treat it as a stand-in, not as words that the user or Claude wrote.